**Permission-mode class changes and held messages**

For cross-session messaging, a Claude Code session's permission-mode class is either bypassing (it bypasses permission prompts) or prompting (every other session). The class feeds the default rules that decide whether a message from another session is delivered or held for approval. When a session's class changes while messages are held, Claude Code re-applies the inbound rules, delivers whichever messages the rules now accept, and shows a notice.